**Q: We want our own video layout for real Zoom meetings inside our web app. My understanding is that this calls for the Meeting SDK and not Zoom's Video SDK. Correct?**

Yes. The `zoom-meeting-sdk-web` skill in the partner-built Zoom plugin makes this a hard routing rule. When a user wants a custom video user interface for a Zoom meeting in a web app, the skill tells Claude to route them to Meeting SDK Web Component View, not Video SDK. The one exception is a user who is explicitly building a non-meeting session product.

The distinction rests on what each product customizes. Meeting SDK Component View provides a custom UI for a real Zoom meeting. Video SDK Web provides a custom UI for a non-meeting video session product. Since your sessions are actual Zoom meetings, Component View is the route.